An infrastructure engineer, Diego, automates teardown of test environments. One step removes the place where the Claude API sends trace spans. His current check is to list everything again and see whether the entry vanished, which feels clumsy. He wants the removal call itself to tell him it worked.

It does. The Claude API's beta Delete a Telemetry Destination endpoint, `DELETE /v1/organizations/telemetry_destinations/{destination_id}`, answers a successful call with status 200 and a `BetaDeletedTelemetryDestination` object:

```json
{
  "telemetry_destination_id": "telemetry_destination_id",
  "type": "telemetry_destination_deleted"
}
```

The object has two fields. `type` is `"telemetry_destination_deleted"`, and `telemetry_destination_id` holds the ID of the destination that was removed, in the form `tdst_...`. Diego can check both values and log the ID. Reading the destination afterward won't work, because deleted destinations can't be read, listed, or restored.